The PHI rule for Enterprise Frontier Safeguards (EFS) on Claude models on Google Cloud (Google managed) is a flat exclusion. EFS, a beta feature that keeps retained prompts and responses in a platform's own Cloud Storage bucket, must not be used for traffic that includes protected health information (PHI). Signing a Business Associate Agreement (BAA) with your cloud provider creates no exception. A BAA with Anthropic has a separate consequence: EFS is not currently available to that company's organization on this platform.